**I have git and the GitHub CLI configured on my laptop, and my Claude Desktop session runs over SSH on a dev box. Am I good to click Create PR?**

Not until the dev box is ready too. In an SSH session in the Code tab, Claude pushes the branch and runs `gh pr create` on the remote machine, so `git` and `gh` have to be set up on that machine before you click **Create PR**.

On the remote host, confirm two things with these commands:

```
git push
gh auth status
```

The push needs to work, and `gh auth status` should report that you're logged in. Keep your laptop's setup as well, because PR monitoring requires `gh` installed and authenticated on your machine.